**Retrospective: our first week adding cloud resources for Enterprise Frontier Safeguards**

This retrospective describes an illustrative team preparing a bucket and key for Enterprise Frontier Safeguards (EFS, beta) on Claude Platform on AWS.

**What slowed us down**

*We started on the key too early.* Monday's plan had the AWS KMS key as task one. The sample key policy in Anthropic's customer-managed key guide asks for the workspace's compartment ID, and we had no workspace yet. We created the workspace, then made the key in that workspace's region. It became selectable under the workspace's **Encryption key** setting only after we registered it with Anthropic.

*We looked in the wrong scope.* An engineer searched a workspace's settings for a way to add a bucket. Buckets and keys are added on the Claude Console's Data retention page (`platform.claude.com/data-controls/retention`) with **Organization** selected at the top. **Encryption keys** handles key registration, and **Connect storage** handles buckets.

*We nearly accepted a default.* Our buckets live in a different AWS account from the one we used to sign up for Claude Platform on AWS. **Connect storage** had prefilled **AWS account ID** with the signup account. A reviewer noticed, and we typed in the ID of the storage account.

**What went well**

We scheduled workspace configuration after **Test setup** passed, which is the point at which workspaces can use a bucket.

**Open decision**

The plan had listed both bucket and key as mandatory. EFS requires only the bucket to be ours, and without our key the workspace would use an Anthropic-managed one. Attaching our key is permanent and turns off some features, so it remains registered but unattached until the workspace owners have read the limitations of customer-managed keys.